Five tools out of 18 on one Claude marketplace listing are named for accounts. They are `find_account`, `get_account_status`, `get_recent_account_activity`, `account_company_news`, and `ask_sales_ai_about_account`. All five appear in the tool list of Backstory, the plugin whose tagline is "Get answers on every deal" and which gives Claude a connection to a team's deal and account history.